The platform administrator at a payments startup wrote a check that stops Claude Code from running destructive database commands. Her worry is that an engineer's mod, a plugin running code inside Claude Code, could change a harmless command into a dangerous one after her check has passed it.

Placing the check as a `PreToolUse` hook in managed settings handles this. A `PreToolUse` hook runs before a tool call executes, and a managed one runs before any mod's `tool.call` hook. When it blocks a call, no mod's `tool.call` hook runs for that call at all. When the call goes ahead and a mod rewrites it, Claude Code runs the managed hooks again on the rewritten version, so by default they can still block it. This early position belongs to hooks in managed settings; `PreToolUse` hooks from other settings files and from plugins run after the last mod.